**Telling when a mod should save a call for retry**

A Claude Code mod's call is worth repeating later in two situations, and in both the mod holds on to the arguments. In one, a prompt or command was queued but got dropped without running, as when the user stopped the turn; the result or error then contains `was removed from the queue before it ran`. In the other, the call was refused outright after the user's interruption, which shows up as `the session was stopped and nobody has sent input since`. Beyond `$.prompt.submit` and `$.command.run`, Claude Code v2.1.304 or later is needed for this handling.